**Q: Can the Claude Enterprise cost report tell me how much goes to long-context requests, or to fast mode?**

Both are filterable in `GET /v1/organizations/analytics/cost_report`, the legacy cost report for Claude Enterprise organizations using an API key with the `read:analytics` scope. The `context_windows[]` filter selects context-window pricing tiers and takes `0-200k` or `200k-1M`. The `speeds[]` filter selects the inference mode and takes `fast` or `standard`.

If you'd rather compare than exclude, group instead: `group_by[]=context_window` gives per-tier values and `group_by[]=speed` gives per-mode values. This request keeps only the `200k-1M` tier and splits it by mode:

```http
GET /v1/organizations/analytics/cost_report?starting_at=2026-03-01T00:00:00Z&context_windows[]=200k-1M&group_by[]=speed
```